**In Anthropic's Java SDK I can't work out how to aim the client at Amazon Bedrock. What am I looking for?**

You set a backend on the client builder. Pass `BedrockBackend.fromEnv()` to `.backend(...)` on `AnthropicOkHttpClient.builder()`, and the client uses the default AWS credential provider chain. This program calls Claude Opus 4.6:

```java
import com.anthropic.bedrock.backends.BedrockBackend;
import com.anthropic.client.AnthropicClient;
import com.anthropic.client.okhttp.AnthropicOkHttpClient;
import com.anthropic.models.messages.Message;
import com.anthropic.models.messages.MessageCreateParams;

void main() {
    AnthropicClient client = AnthropicOkHttpClient.builder()
        .backend(BedrockBackend.fromEnv())
        .build();

    Message message = client
        .messages()
        .create(
            MessageCreateParams.builder()
                .model("global.anthropic.claude-opus-4-6-v1")
                .maxTokens(256)
                .addUserMessage("Hello, world")
                .build()
        );

    IO.println(message.content());
}
```

One version caveat applies: the latest SDK sends API version `2026-10-21` by default, which models numbered 4.6 or lower don't support on Bedrock. Pin the last major version before that change for them.